**Q: Am I right that links from an MCP-app widget have to go through the host, since `window.open()` is dead in there?**

Correct. According to the `build-mcp-app` skill in Anthropic's `mcp-server-dev` plugin, the widget's iframe sandbox lacks `allow-popups`, so `window.open()` does nothing, and an `<a target="_blank">` anchor does nothing for the same reason. The host-mediated route is `openLink` on `app`, the widget's ext-apps `App` instance:

```js
await app.openLink({ url });
```

For ordinary anchors, intercept the click, cancel the default behavior with `e.preventDefault()`, and hand the anchor's address to the host:

```js
el.addEventListener("click", (e) => {
  e.preventDefault();
  app.openLink({ url: el.href });
});
```